**New to Claude prompt caching. What do the two cache lifetimes cost, and does a miss hurt less on the short one?**

Claude prompt caching stores a request's prefix (its repeated opening part) for either the default 5 minutes or 1 hour. Writing to the 5-minute cache costs 1.25x the model's input price, and writing to the 1-hour cache costs 2x.

A miss is billed the same way on both: the whole prefix is charged at the cache write price rather than the much lower read price. A 5-minute miss therefore costs 1.25x the input price on the full prefix, and a 1-hour miss costs 2x. The longer duration makes each write dearer in exchange for surviving longer pauses.